An empty `fallback_credit_token` on a Claude refusal shortens fallback credit recovery (beta, `fallback-credit-2026-07-01`). Both attempts that depend on the token, the continuation of the partial response and the credited resend, are skipped. What remains is a plain resend to the fallback model, and only when the refused response has no `server_tool_use` or `mcp_tool_use` blocks. In Python, with `details = response.stop_details`:

```python
token = details.fallback_credit_token
attempts = []
if token:
    ...  # add the token-bearing attempts
types = {block.type for block in response.content}
if types.isdisjoint({"server_tool_use", "mcp_tool_use"}):
    attempts.append((messages, None))
```